Ninety percent of agent sessions will be proactive within a year or two, according to a forecast published on claude.com on July 10, 2026. A proactive session is one in which the agent discovers a problem, scans the codebase and sends the engineer a message with the fix. The forecast, along with the expectation that engineering teams will adopt this as their default, came from Cognition's Silas Alberti, whose team trains and tests the models behind Devin.